Having just installed a new add-on for Claude, Aiko, a nonprofit program director, is looking at an empty session and does not know what to type first.

With Anthropic's productivity plugin from the knowledge-work-plugins repository, the first step is the `/start` command, which initializes tasks and memory and opens the dashboard. The README's example workflow shows the result:

```
You: /start

Claude: [Creates TASKS.md, CLAUDE.md, memory/ directory, and dashboard.html]
        [Opens the dashboard in your browser]
        [Asks about your role, team, and current priorities to seed memory]
```

TASKS.md is the markdown task list. CLAUDE.md is working memory, and memory/ is deep storage. The file dashboard.html is the local visual dashboard. Aiko's answers about her role, team and priorities give the memory its starting content.